# How to branch on `error_code` in an External Storage script

External Storage is the Admin API's registration of a bucket that you own, used with Enterprise Frontier Safeguards (beta) on Claude Platform. You register a bucket, activate it, and attach it to a workspace. Failed activate and attach requests often carry `error.details.error_code`, which this Python function turns into a next step for an Amazon S3 bucket.

```python
def next_step(body, headers):
    details = body.get("error", {}).get("details") or {}
    code = details.get("error_code")

    if code == "storage_verification_failed":
        return [(c["check"], c["role"], c["message"])
                for c in details["failed_checks"]]
    if code == "authorization_check_unavailable":
        return f"resend after {headers['Retry-After']} seconds"
    if code == "grant_required":
        return "check accepted terms, resend, then ask the account team"
    if code == "approval_required":
        return "get approval to turn off Anthropic Human Review"
    return "unhandled: inspect the full response"
```

1. **`storage_verification_failed` (400).** On activate, `failed_checks` holds one object per problem, with `check`, `role`, and `message`. Correct all of them and activate again. A check named `already_registered` follows a separate fix.
2. **`authorization_check_unavailable` (503).** Anthropic's approval couldn't be checked just then, and nothing changed. Pause for the seconds given in `Retry-After` and repeat the identical request.
3. **`grant_required` (400).** Approval can cover a whole organization or selected workspaces, and on attach this code means the workspace isn't covered. Nothing changes. Confirm that an Organization Admin accepted the EFS and Enterprise Data Controls terms, then ask your Anthropic account team to approve the workspace. A fresh approval needs a short while to reach the API, so resend if it was just granted.
4. **`approval_required`.** Attach can return this code, which concerns Anthropic's approval to turn off Anthropic Human Review.

Register and activate can return the codes in items 2 and 3 too. Their message refers to the organization's approval, since no workspace is involved yet.